**Q: The month-end close in the Small Business plugin says I have uncategorised bank transactions in Zoho Books. Surely Claude can list them for me so I can code them right in the chat?**

It can't list them, because the individual lines are not available through the Zoho Books connector. Only the count per account is. The month-end-prep skill in Anthropic's Small Business plugin therefore tells Claude to give you the number and the account it belongs to, and to explain that the lines are categorised inside Zoho Books. The path is Banking → account → Uncategorized. According to the skill, that categorising is done before the close advances.